Claude Managed Agents (beta) is not currently eligible for Zero Data Retention (ZDR) or for HIPAA Business Associate Agreement (BAA) coverage. The ZDR rule has one exception: self-hosted Managed Agents under Legacy ZDR. Sessions in Managed Agents are stateful resources, and their transcripts persist until you delete them.